Before an AI tool is trusted with new decisions, it can be checked against the decisions a team has already made. How to run that test is a topic promised for a December 3, 2026 session with Shopify's Farhan Thawar, along with which parts of peak preparation agents earned a place in and which calls still belong to a person. The session is the claude.com webinar "Engineers, agents, and Black Friday: what Shopify learned at peak."